**Attributes inside `web_fetch.url_sources`**

`tools.agent_toolset_20260401.configs.web_fetch.url_sources`, in the `anthropic_beta_agent` data source of the Anthropic Terraform provider (public beta), reports which sources contribute URLs that an agent's `web_fetch` tool may fetch. Its nested schema has three read-only attributes: `client_tool_results` for custom tools' results, `server_tool_results` for results of the web_search and web_fetch tools, and `user_input` for the text of user messages.

```
tools.agent_toolset_20260401.configs.web_fetch.url_sources.client_tool_results
tools.agent_toolset_20260401.configs.web_fetch.url_sources.server_tool_results
tools.agent_toolset_20260401.configs.web_fetch.url_sources.user_input
```